A flooring showroom's design assistant needs Claude to search tile samples. The search MCP server already runs at `http://search-mcp.internal:8080`, an address that means something only on the company's own network.

MCP tunnels on Claude Platform (research preview, access by request) give it a name Claude can reach. In the Anthropic Helm chart's `values.yaml`, the developer adds one route per upstream MCP server, meaning each server the tunnel leads to. A route maps a short name to a URL:

```yaml
gateway:
  config:
    routes:
      search: http://search-mcp.internal:8080
```

Claude then reaches the server at `search.<your-tunnel-domain>`.

Managed clusters call for one more check. Some managed Kubernetes distributions allocate the Service CIDR (the address range for Services) outside the standard private ranges. If a route targets an in-cluster Service there, she also adds `gateway.config.upstream.allowed_ips` for upstream IP validation.